An insurance company runs a claims-summary tool on Claude, and its infrastructure lead wants the encryption key for Claude data to live in the company's own Google Cloud project. Customer-managed encryption keys (CMEK) with Google Cloud KMS fit this goal.

The setup has three parts. The team creates a key in Cloud KMS, Google Cloud's key management service. It gives Anthropic access to that key. Then it puts the key to use in Claude Platform, Claude Enterprise, or Claude Models on Google Cloud (Anthropic managed), whichever product the team uses.

A developer who would rather not click through the consoles can have Claude Code set up the feature with this prompt:

```text
/claude-api help me configure a customer-managed encryption key with Google Cloud KMS
```